**Our Macs are managed by an MDM that isn't Intune, and our Conditional Access policy requires compliant devices. Does that rule out brokered sign-in in Claude Desktop on 3P?**

No. Under a policy that requires a compliant device, a Mac signing in through the OS identity broker must be marked compliant in Intune as the policy requires, but a different MDM can still manage it. Use the partner device-compliance integration, which reports compliance to Intune and Entra. The baseline macOS requirements remain: Intune Company Portal installed, MDM enrollment, Entra ID registration, and an Extensible SSO configuration profile of type Redirect, pointed at the Microsoft Enterprise SSO plug-in and deployed through your MDM.